A long conversation or agent loop on the Messages API can shrink its requests and start receiving tokens sooner by letting the server hold the conversation. Every request after the first then contains just the new messages. The feature that does this is message threads, which is in beta. To use message threads and get the lower time to first token, send the `message-threads-2026-08-12` beta header.